Staff were already acting on what their health-data visualizations showed, and for that reason they wanted to keep them. That is how Kristy Crabtree described the attitude of a humanitarian team in Burkina Faso toward its offline dashboards, adding that she thought they "might protest if we refused" to let them continue. The dashboards were built with Claude during a pilot run by the International Rescue Committee (IRC), where Crabtree is Global Lead of Technology for Programs. She gave this account in a Claude Enterprise customer Q&A with Anthropic.